**Knowing when to stop paging through Message Batches**

A loop that walks through pages of Message Batches in the Claude API needs a signal that tells it whether another request is worthwhile. Each response from `GET /v1/messages/batches` (List Message Batches) carries a true-or-false value for this purpose. It is true when additional results remain in the direction that was requested, and false when none remain that way. The field is named `has_more`.